Users of Carlos's research dashboard stare at a spinner while helper agents work. He wants a short status line for each helper, and he was about to write his own summarizer.

The TypeScript Agent SDK can produce those lines. Setting `agentProgressSummaries: true` in the options for `query()` generates one-line progress summaries for subagents, the helper agents in his session. The summaries are forwarded on `task_progress` events in the `summary` field, which is the text Carlos displays.

```typescript
import { query } from "@anthropic-ai/claude-agent-sdk";

for await (const message of query({
  prompt: "Compare the three vendor proposals",
  options: { agentProgressSummaries: true },
})) {
  console.log(message);
}
```

The option defaults to `false`, so Carlos has to turn it on explicitly. It applies to foreground and background subagents alike.